**Q: Am I right that the Timebase Historian plugin can set up new tags, and not only read the ones that exist?**

Yes. Creating datasets and adding or editing tags in the Timebase Historian is the work of the manage-tags skill, one of six skills in the Timebase Historian plugin listed in the Claude marketplace. With manage-tags you can create a new dataset along with its retention, add new tags with their data type, description and units, or change an existing tag's details. Putting time-series values into a tag is handled by a different skill in the plugin, write-values, which writes to existing tags.